**Q: When the TRES plugin asks me for exchange credentials, how will I know which values are sensitive and which I can leave out?**

The `tres-wallets-upload` skill in the TRES Finance plugin for Claude Code gives Claude two labelling rules for the credential step, EX-3. First, for any field whose name (`field.name`, the credential key returned by the `exchangeRequiredFields` query) contains "secret", "private", "signing" or "passphrase", Claude is told to note that the value will be stored securely. Second, optional fields are to be labelled clearly as `(optional)`, and the skill gives an OKX sub-account as its example of such a field. The skill's prompt template shows both styles: "**API Secret** (required, will be stored securely)" and "**Tags** (optional)".